**Do I really need a tool call just to get Claude to cite my documents?**

*I was told search result blocks only work inside a tool result. My backend already has the passages before I call the Messages API. Do I have to fake a tool round trip?*

No fake round trip is needed. On the Messages API, a `search_result` content block (your text plus a `source` and a `title`) has two valid homes: inside a tool result, or directly in a user message as top-level content. Put the blocks in the user message, set `"citations": {"enabled": true}` on each, and Claude can cite them. Citations are off by default, so that setting matters. What you heard does hold for Managed Agents, which accepts `search_result` blocks only in tool results.